**One follow-up batch, or many?**

*Beginner here. If a Claude request pauses in a Message Batch, I figured I resume it once and I'm done. My teammate says I need a loop. Who's right?*

Your teammate. A resumed request can pause again, so Resumable Messages (beta, header `resumption-2026-10-08`) in the Message Batches API works as a cycle:

1. Wait until the batch ends.
2. Open the message of each `succeeded` result and look for `stop_details.resumption`.
3. If its `type` is `available`, the request paused. Send its `token` back in a new batch, promptly and without streaming. End that request with one `assistant` message holding the turn's `content` blocks so far, or add no message if no block is complete.
4. Run the same check on the new batch's results, and repeat until the turn ends.